Seven pieces of metadata must accompany each output in the Allotrope Simple Model (ASM), a JSON standard for instrument data, as the instrument-data-to-allotrope skill (Anthropic's bio-research plugin) states. Three concern the original file: its name (`file name`), its path (`UNC path`) and the instrument software that produced it (`software name`). Two concern the converter: a parser identifier such as "allotropy_beckman_coulter_biomek" (`ASM converter name`) and a version string (`ASM converter version`). The remaining two are the output filename (`ASM file identifier`) and a system ID or "N/A" (`data system instance identifier`). All seven form the data system document.